**What comes back from `POST /v1/user_profiles`, and which part should I keep?**

The Claude API returns the new user profile, the object that stands for one end customer. Its `type` is `"user_profile"` and its `id` starts with `uprof_`, as in `uprof_011CZkZCu8hGbp5mYRQgUmz9`. The object also includes `name`, `access_type`, `external_user_details`, `metadata`, `programs`, `enforcement_status` (for example `"unrestricted"`), `enforcement_actions`, `created_at` and `updated_at`.

Keep the `id`. Write it to your customer record, and have each service instance look it up there. Instances shouldn't create profiles of their own, since the endpoint isn't idempotent: each call produces another user profile, even with a `reference_id` (your own customer identifier) that matches an existing one.